Industries where system failures carry severe consequences have requirements that, Anthropic's customer story says, match Anthropic's commitment to safe and reliable AI. The customer's side of that point is put bluntly: "If you don't build AI safety-first in our world, lives are put at risk." The words belong to Kriti Sharma, who leads IFS Nexus Black as CEO and who described its work as taking place "in environments where safety and compliance aren't optional."